**`model` and `query_source` on Claude Code's assistant response event**

`model` and `query_source` are attributes of the `claude_code.assistant_response` OpenTelemetry event in Claude Code. `model` is the model identifier, for example "claude-sonnet-5". `query_source` names the subsystem that issued the request. Example values include `"repl_main_thread"`, `"compact"`, and `"agent:custom"`, the last of which marks a user-defined subagent.